`TimeoutError` is raised inside Claude's running code when the result of a pending programmatic tool call does not arrive within about 4 minutes. Programmatic tool calling is the Claude API feature where a script in the code execution container (`code_execution_20260120` or later) calls your tools. The error shows up in the `code_execution_result`:

```json
{
  "type": "code_execution_result",
  "stdout": "",
  "stderr": "TimeoutError: Calling tool ['query_database'] timed out (no response after 270s).",
  "return_code": 0,
  "content": []
}
```

In this example `return_code` is 0 and the message is in `stderr`. Claude receives the error there and typically retries the call.